**Q: File layout of `merchant_agent_runtime`? Which module has what?**

There are two modules in `merchant_agent_runtime`, the Messages API turn loop for the merchant agent in Anthropic's `commerce-agents` repository. `orchestrator.py` holds the `MerchantAgent` class: its constructor, `stream_turn` and `update_memory`. `analysis.py` holds `build_analysis_delegate` and `AnalysisRunner`, which is the loop behind the `run_analysis` tool. The repository's four example APIs are host applications built around the package, and `examples/demo_common/merchant.py` is the file to read for how they wrap it.